A game studio's internal item lookup bot treats every piece of Claude's reply as text. Once the developer adds reasoning and a lookup tool, the replies contain other kinds of pieces, and the terminal output needs to label each.

A Claude Messages API response holds a list of content blocks in `response.content`, and each type keeps its data in a different field. Thinking is in `block.thinking`, a tool call's arguments are in `block.input`, and prose is in `block.text`. Python code can branch on `block.type`:

```python
for block in response.content:
    match block.type:
        case "thinking" if block.thinking:
            print(f"[thinking] {block.thinking}")
        case "tool_use":
            print(f"[tool_use] {block.input['id']}")
        case "text":
            print(f"[text] {block.text}")
```

The guard `if block.thinking` skips thinking blocks with no text. This example assumes a tool with an `id` argument, and a request using `thinking={"type": "adaptive", "display": "summarized"}` so that there is thinking text to show.